A technical recruiter has always screened for developers who produce a lot of code quickly. His client's team now leans on AI agents, and he needs to know which candidates still stand out.

At Code w/ Claude SF 2026, Fiona Fung, Director of Engineering for Claude Code and Claude Cowork, said she had indexed heavily on two profiles for the Claude Code engineering team. One was creative builders with product sense, people deeply curious and passionate about shipping products that solve problems. The other was engineers with deep systems expertise. When she joined, she noticed the team was missing experts with systems backgrounds, which it needed when building Claude Code on the Web to ensure Claude could run everywhere. Fung indexed less on raw throughput, which she said the models handle, and focused on where human expertise is still needed.